**Three tool results went out in a single `events.send` call to Managed Agents, one was stale, and none registered. Intended?**

Yes. In Claude Managed Agents (beta), the server refuses the whole request when it refuses one of its events. With workflow runs, whose agents work in threads the server archives, a result for an archived thread's call can return 400 and take valid results down with it. Send each tool result in its own request. In this Python SDK example, `pending` holds your pairs of call ID and result text:

```python
for call_id, text in pending:
    try:
        client.beta.sessions.events.send(
            session_id,
            events=[{"type": "user.custom_tool_result",
                     "custom_tool_use_id": call_id,
                     "content": [{"type": "text", "text": text}]}],
        )
    except anthropic.BadRequestError as error:
        print(f"Result refused: {error.message}")
```

On a refusal, drop the result if its thread's status is `terminated`.